A postdoc in combinatorics has spent months on an open question and wonders whether Claude Code can make a serious attempt at proving or refuting it, leaving her a single document to check at the end. Anthropic's math-proof plugin is built for this. It is listed in the `claude-plugins-official` marketplace, is licensed Apache-2.0, and adds two Claude Code skills for hard, research-level mathematics problems: `/math-proof:solo` and `/math-proof:siege`. The two share a pattern. Each takes one problem stated in full, so she writes out the complete statement rather than a hint of it. Each keeps everything it writes in a run folder. Each switches Claude Code's web tools off for the duration of its run. Both finish by producing a self-contained file, `proof.md`, which is the document she would then read and check.